A district technology specialist is reading through Anthropic's teacher skills and wants to know what Claude does first when it builds a lesson's printable pages, and how it learns the right data format. The steps are in `rendering/claude-artifact.md`, part of the `k12-lesson-plan-creation` skill in the anthropics/k12-teacher-skills repository.

Claude creates the canvas from the Design type with just the lesson title and writes the artboards, the individual printed pages, afterwards. If no document in the lesson became Design pages, it skips the canvas. The reply to the creation step contains the canvas link and the Design type's own instructions, and from then on Claude follows those instructions for writing the canvas's data and formatting each artboard. Reading and writing that data may need a second tool, so the file tells Claude to load it before deciding that it can't write to the canvas.